Keeping Pro features available without a gap requires no action at the end of the month or year. Once you subscribe, a new billing period follows the old one by default, monthly for monthly subscribers and annually for annual ones. This behavior is the automatic renewal of the Claude Pro plan, and canceling the plan, which is allowed at any time, is the option for anyone who chooses to stop.